Not storing data and storing it with protections are the two approaches behind Anthropic's arrangements for the Claude API. In the first, prompts and responses are not kept at rest once the response has been returned, with exceptions for legal compliance and combating misuse; this is zero data retention (ZDR). In the second, retention is allowed under safeguards for protected health information (PHI); this is HIPAA readiness. Their feature coverage differs, and an organization handling PHI with HIPAA readiness does not also require ZDR.